Matching versions is the rule to remember when a Java project reaches Claude through a cloud platform. The project keeps `anthropic-java`, the base Anthropic Java SDK artifact, and lists one more artifact next to it with an identical version number, such as 3.24.0 for both. Which one to list depends on the platform: Foundry takes `anthropic-java-foundry`, Bedrock takes `anthropic-java-bedrock`, Vertex takes `anthropic-java-vertex`, Claude Platform on AWS takes `anthropic-java-aws`, and Claude Models on Google Cloud (Anthropic managed) takes the beta `anthropic-java-google-cloud`.